The owner of a fishing charter app reports a bug: questions about regional fishing news get a sourced answer right away, while weather questions come back with no answer text for the customer. Both paths send a single request to the Claude API.

The two paths use different kinds of tool. Web search is a server tool, so Claude runs the search on Anthropic's infrastructure and returns cited results in the same response. The app's `get_weather` function is a client tool. Its first response carries a `tool_use` block, which is Claude's request for the lookup. The app must run the lookup and send a second request containing a `tool_result` block before Claude can reply with the answer.

Adding that second request fixes the weather path. One caveat applies to search: results are not simply handed back when Claude calls it in the same group of parallel tool calls as a client tool.